**Restarting the orchestrator without killing hooks**

Ravi schedules orchestrator upgrades for 3 a.m., hoping no runner is being launched at that moment. He administers a Claude Code self-hosted environment (public beta on Team and Enterprise plans), where the orchestrator runs a `spawn-runner` hook to start runners on demand.

A flag replaces the guesswork. Started with `--shutdown-drain-sec`, the orchestrator responds to `SIGTERM` by giving running hooks up to that many seconds to finish, so a stop or restart doesn't cut them off. This command allows 70 seconds:

```bash
claude self-hosted-runner orchestrator \
  --environment-secret-file /etc/claude/environment-secret \
  --hooks-dir /etc/claude/hooks \
  --shutdown-drain-sec 70
```

Ravi confirms the installed version before editing the start command. The flag requires Claude Code v2.1.299 or later, and an older version exits at startup with `error: unknown flag --shutdown-drain-sec`.